**Changed my batch call to the beta client but left the imports alone. Is that enough?**

*Claude Java SDK. The class is still called `BatchCreateParams`, so I figured my existing import carries over to `client.beta().messages().batches()`.*

It doesn't carry over. The params classes for beta Message Batches, `BatchCreateParams` and `BatchResultsParams`, have the same simple names as the non-beta ones but live in a different package. Import the one that matches the client path you call:

```java
// for client.messages().batches()
import com.anthropic.models.messages.batches.BatchCreateParams;
```

```java
// for client.beta().messages().batches()
import com.anthropic.models.beta.messages.batches.BatchCreateParams;
```

Because the names are identical, the import line is the place to check. The beta package is `com.anthropic.models.beta.messages.batches`, and the standard one is `com.anthropic.models.messages.batches`.